**I'd like to compare old-style and new-style resource subscriptions in the MCP Inspector before touching my own server. Is there something ready-made to run?**

Yes, the Inspector repository ships composable test servers driven by JSON configs. Use `subscriptions-legacy-http.json` for the legacy era (before MCP revision 2026-07-28) and `subscriptions-modern-http.json` for the modern era. After cloning the repo and building the test servers, start either from the repo root:

```bash
node test-servers/build/server-composable.js --config test-servers/configs/subscriptions-legacy-http.json
node test-servers/build/server-composable.js --config test-servers/configs/subscriptions-modern-http.json
```

Each server prints its URL on stderr. Use that printed URL, because a busy port makes the server bind the next free one. Add it in the Inspector with the matching Protocol Era. The legacy config also serves an `update_resource` tool, so you can drive the notification round-trip yourself.